Teams that reach Claude through Claude Platform on AWS or through Claude Models on Google Cloud (Anthropic managed) can submit bulk Messages API work for asynchronous processing, just as teams on the Claude API can. A large evaluation run or a bulk summarization job that needs no immediate answer fits on any of these three platforms. The interface for such jobs is called the Message Batches API.